**Spot the gaps: a draft plan for Claude Platform CMEK on Azure Key Vault**

A team wrote this plan for a customer-managed encryption key (CMEK):

1. Use our busiest existing workspace.
2. Let the vault administrator do everything.
3. Keep the vault's network default action at `"Deny"` and create the key from any laptop.
4. Ask Anthropic about enablement afterward.

**Step 1.** The workspace has to retain data, and a new one is preferable. Data already in an existing workspace stays under Anthropic's key.

**Step 2.** Rights to create keys and assign RBAC roles on the vault are necessary but not enough. Creating Anthropic's service principal in the Entra tenant takes Application Administrator, Cloud Application Administrator, or an equivalent custom role. Inside Claude, an Organization Admin is needed on Claude Platform. On Claude Enterprise the role would be Owner or Primary Owner, and the team would need to know which features turn off or change.

**Step 3.** `"Deny"` is acceptable, but two parties must get through. Anthropic's outbound IP addresses belong in the vault's `ipRules`, and the `az keyvault key` commands have to come from an address the vault allows.

**Step 4.** This belongs at the top. Before setup starts, CMEK must be on for the organization, the Compliance API must be on, and Anthropic must have approved the organization for Access Transparency.

With the plan corrected, the team can work by hand or have Claude Code do the setup with this prompt:

```text
/claude-api help me configure a customer-managed encryption key with Azure Key Vault
```